**Q: A sister team already handled the Claude Fable 5 to Claude Fable 5.2 upgrade. Which of their fixes can we reuse for Claude Mythos 5 to Claude Mythos 5.2?**

Four of the breaking changes apply to Claude Mythos 5.2 exactly as they do to Claude Fable 5.2:

- **Forced tool choice:** `tool_choice` of type `any` or `tool` returns a 400 error.
- **History edits:** changing earlier turns invalidates later `thinking` blocks, so keep history append-only if your code builds the `messages` array.
- **Computer use:** `computer_20251124` returns a 400 error everywhere except Amazon Bedrock. Declare `computer_toolset_20260801` instead.
- **Advisor tool (beta):** the executor needs `claude-fable-5-2` or `claude-mythos-5-2` as its advisor.

Confirm first that your organization has access to Claude Mythos 5.2, which is limited to organizations verified through Anthropic's verification programs.